**I've been going through Anthropic's changelog to work out which updates apply to us. Which kind of account was the Claude Code fast mode on Google Cloud update filed under?**

It was filed under the API account type. Anthropic's changelog entry of November 10, 2026, titled "Fast mode in Claude Code is now supported on Google Cloud," lists "API" as its account type, "Fast mode" as the feature and "Engineering" as the department. The entry itself announced that fast mode in Claude Code can be used on Google Cloud with Claude Fable 5.2, in the Global, US, and EU regions, from Claude Code 2.1.322 onward.